**The project is closed, but its storage is still connected**

Renée, an IT administrator at a design agency, retires a finished client project by archiving its Workspace through the Claude API. The call returns HTTP 409, and she is unsure whether the archive happened.

The error code is `storage_attached_during_archive`. The Workspace was in fact archived. However, External Storage was attached to it during the archive, and that storage is still attached.

Detaching it takes a second archive request to the same endpoint:

```
POST /v1/organizations/workspaces/{workspace_id}/archive
```

The condition is who makes the call. The repeat archive must come from a caller with the `data-controls:external-storage:attach` permission. If Renée lacks that permission, she hands the step to a colleague who holds it, and that colleague archives the Workspace again.